# Choosing how to pass a request body to the `ant` CLI

The `ant` CLI, Anthropic's command-line tool for the Claude API, takes request data in three ways. The shape of the data decides which one fits.

| Your data | Mechanism |
| --- | --- |
| Scalar fields and short structured values | Flags |
| Nested or multiline bodies | A document on stdin |
| File contents that belong in a string or binary field | An `@file` reference |

**Pick flags when the values are short.** A scalar field, such as a title, maps directly to a flag. A structured field accepts strict JSON or a relaxed YAML-like syntax, in which keys are unquoted and quotes around strings are optional. Arrays come from repeatable flags: every `--tool` or `--event` appends one element.

**Pick stdin when the body is deep or long.** A JSON or YAML document can supply the full request body. The CLI sends all of its fields, even nested ones that have no matching flag. A document and flags can be used together: the CLI merges them, and the flag wins where both set a field.

**Pick a file reference when the content already lives on disk.** Put `@` before the path and wrap the value in quotes. This works in string-valued fields of a stdin document and in structured flag values. This command for the beta agents resource uses all three mechanisms:

```bash
ant beta:agents create \
  --name "Researcher" --model '{id: claude-opus-5-6}' <<'YAML'
system: "@./prompts/researcher.txt"
YAML
```

A flag that expects a file path is a separate case and accepts the bare path with no `@`:

```bash
ant files upload --file ./report.pdf
```